Six slash commands and four skills make up the working parts of one EV charging plugin in the Claude marketplace. Users can type `/charge-point`, `/charge-points`, `/charger-report`, `/charges`, `/diagnose` or `/help`. Alongside them sit skills named `monta-api`, `monta-charger-troubleshooting`, `monta-charging-operations` and `setup`. This set belongs to the Monta plugin, which connects Claude to Monta's hosted MCP server.